Rosa, a support engineer, opens a Python notebook that a teammate shared for searching help articles with the Claude API. The notebook imports a package that her environment doesn't have yet, so she can't run the part that turns article text into lists of numbers.

The missing package is the VoyageAI Python library. VoyageAI is the recommended provider of text embeddings, the numerical representations of meaning used in semantic search, because Anthropic doesn't currently provide embedding generation. Installing the library comes first, and in a notebook cell Rosa runs:

```bash
%pip install voyageai
```

After that she can use `import voyageai` and create a client with `voyageai.Client()`. She also needs a separate VoyageAI account and an API key, which is free to get started and is stored in her `.env` file as `VOYAGE_API_KEY`.